A developer has a per-task spending limit and a Claude API agent that farms out file summaries to separate requests. Which model and effort should those requests use? Whatever suits summarizing, regardless of what the main agent runs on. The test is whether the full task ends up acceptable in seconds, quality and cost, and the limit must hold for the main agent's spend plus that of the helper requests. This whole-configuration view is how subagents are assessed.